**Fetching only recently changed servers from the MCP Registry**

When a client wants just the servers that changed after a certain moment, the MCP Registry, currently in preview, can narrow its server list by time. The moment is expressed as an RFC 3339 date-time, for instance `2025-10-23T00:00:00.000Z` for the start of 2025-10-23. It goes on the `GET /v0.1/servers` endpoint as the value of the query parameter `updated_since`:

```bash
curl "https://registry.modelcontextprotocol.io/v0.1/servers?updated_since=2025-10-23T00:00:00.000Z"
```